**Q: Someone told me my Zoom Meeting SDK auth timeout on Windows needs a "message loop." What goes in it, and where does it run?**

The fix in the Zoom plugin's troubleshooting checklist, part of Anthropic's knowledge-work-plugins repository, is a loop around `PeekMessage()` that uses the `PM_REMOVE` flag and calls `TranslateMessage()` and `DispatchMessage()` for each message it retrieves:

```cpp
MSG msg;
while (PeekMessage(&msg, NULL, 0, 0, PM_REMOVE)) {
    TranslateMessage(&msg);
    DispatchMessage(&msg);
}
```

The checklist calls for this loop in two places. One is the period when your app waits for authentication to complete, and the other is the main event loop. Check that both have it.